`workflows` is the member of a Managed Agents `multiagent_20261001` configuration that decides whether the agent can start workflow runs. When enabled, it contains `inline_agents`, which says whether a run's plan can define inline agents that are not saved, and `predefined_agents`, the saved agents a run's plan can use, each resolved to a specific version. It is found under `multiagent` in the Claude API response to `POST /v1/agents` (beta, `anthropic-beta: managed-agents-2026-04-01`).

```json
{
  "workflows": {
    "type": "enabled",
    "inline_agents": {"type": "enabled"},
    "predefined_agents": [{"type": "agent", "id": "<agent id>", "version": 1}]
  }
}
```